Tomás is on the phone with his mother, a retired teacher who uses Claude for Android to plan her vegetable garden. She isn't seeing the latest features he described to her, and he needs a sequence he can read aloud, one tap at a time. The app may need a manual update, and that takes five steps:

1. Open the Google Play Store app.
2. Tap the profile icon at the top right.
3. Tap "Manage apps & device."
4. Under Updates available, tap "See details."
5. Tap "Update" next to Claude for Android.

These are Google's instructions, so Tomás tells her at the outset that all five steps happen in the Google Play Store app, and he waits for her to confirm each one before reading the next.